A logistics startup has a Rust worker that sends a day's delivery notes to Claude in one go and checks back every minute. The developer adds a one-minute pause between checks, and the build fails on that line.

The worker uses the Message Batches API through the Claude API Rust SDK, where waiting means polling the batch until it ends. The pause calls `tokio::time::sleep`, which requires tokio's `time` feature. One command adds it:

```
cargo add tokio --features time
```

With the feature enabled, the waiting loop can sleep between status checks. In this code, `batch` is the value that `create` returned.

```rust
let batches = client.messages().batches();
while batch.processing_status != MessageBatchProcessingStatus::Ended {
    tokio::time::sleep(std::time::Duration::from_secs(60)).await;
    batch = batches.retrieve(&batch.id).await?;
}
```

The pause matters because a batch can take up to 24 hours, and the worker would otherwise call `retrieve` back to back for that whole time.